**What a SaaS renewal record has to capture**

Tracking a subscription renewal means recording who the vendor is, which agreement applies, its dates, and how it renews. In claude-for-legal, Anthropic's GitHub repository of legal plugins, that record names the `counterparty` and `agreement`, gives `signed_date` and `initial_term_end`, and states the `renewal_mechanism` (for example "auto-renew annual"). It continues with `notice_period_days`, `cancel_by_effective`, `price_on_renewal`, `annual_value`, `business_owner` and `clm_id`, and ends with `status` set to `active`. The saas-msa-review skill in the commercial-legal plugin lists these as the fields that the renewal-tracker register expects at handoff.